# Self-test: versions, models and consent for Claude's computer use tool

**1. Name the two computer use tool versions that came before `computer_toolset_20260801`.**

They are `computer_20251124` and `computer_20250124`. Integrations on either version have a migration path to the toolset.

**2. Which beta headers are listed for computer use?**

Two are listed: `computer-use-2025-11-24` and `computer-use-2025-01-24`. A request that declares `computer_toolset_20260801` needs no beta header.

**3. A team runs `computer_20251124` on Claude Opus 4.6 and wants the toolset while keeping the model. Is that possible?**

No. Claude Opus 4.6 supports computer use only through `computer_20251124`, which requires a beta header. Claude Opus 4.7, Claude Sonnet 4.6 and Claude Opus 4.5 share that limit. Adopting the toolset means also choosing a model that accepts it.

**4. List the model IDs that support computer use in at least one tool version.**

There are 19: `claude-haiku-4-5-20251001`, `claude-haiku-5-5`, `claude-sonnet-4-6`, `claude-sonnet-5`, `claude-sonnet-5-5`, `claude-sonnet-5-6`, `claude-opus-4-5-20251101`, `claude-opus-4-6`, `claude-opus-4-7`, `claude-opus-4-8`, `claude-opus-5`, `claude-opus-5-5`, `claude-opus-5-6`, `claude-mythos-5`, `claude-mythos-5-1`, `claude-mythos-5-2`, `claude-fable-5`, `claude-fable-5-1` and `claude-fable-5-2`.

**5. True or false: any model in that list accepts any computer use tool version.**

False. Support means that the model works with some version. The accepted versions differ from model to model, as question 3 shows.

**6. A product plans to enable computer use for all accounts and tell customers in next month's newsletter. What is wrong with the plan?**

The order is reversed, and consent is missing. A developer should inform end users of the relevant risks and obtain their consent before enabling computer use in the product.